As of December 17, 2024, developers using Claude through Amazon Bedrock or Google Cloud's Vertex AI had preview access to caching of reusable prompt context, while those on the Anthropic API had it at General Availability. Anthropic reported both statuses in an update bearing that date, added to its article about the feature, which is named prompt caching.